# Four misconceptions about cache writes on the Claude API

**"A large `cache_creation_input_tokens` means caching is saving money."** That field of the response `usage` object counts tokens written to the prompt cache, and they cost about 1.25× as a write premium. The savings appear in `cache_read_input_tokens`, the tokens served from cache at a reduced, model-dependent price. The third field, `input_tokens`, is the uncached portion processed at full price.

**"Writes the size of the whole conversation on every request must be a bug in my prompt code."** That is one possibility: the prefix may be rewritten somewhere before the breakpoint, the position up to which the prompt is cached. The other possibility is a cause that leaves no trace in the request bodies.

**"If the payload diff is clean, cache diagnostics will catch what it missed."** Cache diagnostics is an opt-in, server-side comparison of requests, available on some platforms. It shares two blind spots with payload diffing. One arises when thinking is enabled on a model that strips prior-turn thinking blocks. The invalidation then takes place server-side, full-conversation writes follow, and neither method can localize them. The other arises when a single turn appends more than 20 positions (parallel tool-call runs collapse to one) and the earlier entry drops out of the 20-block lookback window.

**"Diffing is always the first step."** For full-size writes on every request, two cheaper questions come first. Does this model strip earlier thinking blocks, and is thinking on? How many positions does one turn append? Once both are excluded, a diff or cache diagnostics can pinpoint where the prefix changed.